Comparing the Claude Agent SDK with Claude Managed Agents shows one similarity and one difference. Neither requires the developer to write the agent loop or tool execution, which sets both apart from the Messages API. They differ in who operates things. The Agent SDK provides its loop and tool execution in a process run by the developer. With Managed Agents, Anthropic hosts the loop, the tool execution, and the runtime.